**The connection dropped during a refresh, I resent immediately, and the resend got a `429`. That normally means wait and retry, doesn't it?**

Only on a first attempt. In Linked billing (Claude Platform OAuth, beta), the immediate second request after a network drop, or after a `5xx` that might have worked, counts only if it returns new tokens. In that case, store them and use only them. If the second request returns anything else, including your `429`, gets no answer, or can't go out in time, don't send that refresh token again. The first request might have replaced it, and a replaced token that reaches `auth.claude.com` after 30 seconds ends the connection. Stop refreshing that customer and link them again.